Sending `user.interrupt` recovers a Claude Managed Agents session that stalled on a memory store mount error in a self-hosted environment, where your own worker executes tools. The symptom is a session that goes `idle` with the `requires_action` stop reason and no error event shortly after a worker claimed its work item. Fix the worker host first, for example by making `/mnt/memory` writable. Then send `user.interrupt`: the work is re-queued, and the next claim retries the mount.